**Q: After switching Claude models mid-chat I see `model_binding_mismatch` entries. Did my harness corrupt the history?**

No. With preserved thinking on the Claude API (Claude Fable 5.2, Sonnet 5.5+ and others), two checks report in the same response. One asks whether the history before a thinking block is unchanged. The other asks whether the current model can read the block at all. `model_binding_mismatch` comes from the second, when a conversation moves to a model that cannot read an earlier block.

These entries are expected and unbilled, have not been a 400 in any test to date, and are not a harness bug. They do represent lost reasoning, so count and report them separately. Only `prefix_binding_mismatch` entries measure edits to history.